**What to include in a Claude Code bug report**

Claude Code's tips for fixing bugs name three pieces of information to give Claude. The first is the command that reproduces the issue and yields a stack trace, such as `npm test` when the failure shows up there. The second is any steps needed to reproduce the error. The third is whether the error is intermittent or consistent, meaning whether it comes and goes or happens every time.